**Q: I assumed the browser toolset in Claude's beta Messages API needs a full `https://` address to open a page, and that going back would be some other tool. Is that how it works?**

Neither assumption holds. The `navigate` tool covers both jobs: it goes to a URL, and it also goes back, goes forward or reloads in history. The protocol may be left off the URL, and when it is, it defaults to `https://`. A bare address is therefore treated as an HTTPS one. The tool's input type is `BetaBrowserNavigateInput`, and a call takes the form of a `BetaBrowserNavigateToolUseBlock` with `name: "navigate"` and `toolset_name: "browser"`.